**Where's the switch for the new unified Claude experience, and can we tell later that somebody changed it?**

On Enterprise plans, the switch is called Chat and Cowork unified, and it's in Organization settings > Capabilities. Turning it on enables the experience for the organization, so that chat and Cowork become one conversation on web, desktop, and mobile. An Owner or Primary Owner makes the change. Changes to the setting are recorded in the activity feed, so that's where to look afterward. Two capabilities have to be on for it to work: Chat, and Cloud code execution and file creation.